**Why a stop reason check misses some compactions**

Code that pauses after threshold compaction, the Claude API's beta automatic summarization feature, might compare the stop reason with `"compaction"`. A blocked summary defeats that check, because `stop_reason` then reads `"refusal"`. To catch both outcomes, inspect the content of the response and look for a block whose type is `compaction`. This Python helper takes a response from `client.beta.messages.create` and returns the block, or `None` if there isn't one:

```python
def find_compaction(response):
    for block in response.content:
        if block.type == "compaction":
            return block
    return None
```